After a merger, Fatima leads product marketing for a payroll company whose two teams call the same feature by different names. Meanwhile the sales staff keep asking for a one-page sheet on how to answer a particular rival.

Anthropic's Marketing plugin includes a skill, meaning a bundled area of guidance, for each need. The `brand-voice` skill covers brand voice documentation, voice attributes, tone adaptation, style guide enforcement and terminology management. The clashing feature names are a terminology management matter and belong there.

The `competitive-analysis` skill covers competitive research methodology, messaging comparison, content gap analysis, positioning and battlecard creation. The sheet that sales wants is a battlecard, so that request falls under this second skill. Both are among the five skills in the plugin, which is published in the GitHub repository anthropics/knowledge-work-plugins.